**The Resend plugin for Claude**

Resend is a plugin in the Claude plugin marketplace for sending and receiving email. Its listing sums it up in one line: "Send and receive emails, build with React Email, follow deliverability best practices". The plugin supplies agent skills for working with Resend, and these cover five areas: email API integration, agent inbox, the CLI (command-line interface), React Email components, and deliverability best practices. The Resend MCP server is included as well.

Each skill has a name and a description of the work it is meant for. The five skills are:

- `agent-email-inbox`
- `email-best-practices`
- `react-email`
- `resend`
- `resend-cli`

One of the five shares its name with the plugin, so `resend` in this list means a single skill and not the whole package.

The `email-best-practices` skill is the one that addresses delivery problems. According to its description, it applies when building email features, when emails are going to spam, and when bounce rates are high. The same skill is meant for setting up email authentication with SPF, DKIM and DMARC, for implementing email capture, and for ensuring compliance with CAN-SPAM, GDPR and CASL.

The marketplace shows a developer tier on the listing, and for Resend that tier is Verified. Verified plugins come from developers whose identity Anthropic has verified, so the label is a statement about who the developer is.